# Decision guide: which List User Activity field answers the question

Administrators of a Claude Enterprise organization can query List User Activity (`GET /v1/organizations/analytics/users`, beta, Claude API) with a key that has the `read:analytics` scope. Each returned row has many fields, and the right one depends on what is being asked.

**"Which Claude products does this person use?"** Compare the product objects. Claude.ai activity is in `chat_metrics`, Claude Code in `claude_code_metrics`, Cowork in `cowork_metrics`, Claude Design in `design_metrics`, Claude Science in `science_metrics`, and Office Agent in `office_metrics`.

**"Is the finance team using Claude in spreadsheets or in email?"** Open `office_metrics`, which separates Office Agent activity into `excel`, `outlook`, `powerpoint` and `word`.

**"How much work goes through Claude Code?"** Use `claude_code_metrics.core_metrics`. Commits made via Claude Code are in `commit_count`, pull requests created that way are in `pull_request_count`, and code volume is in `lines_of_code.added_count` and `lines_of_code.removed_count`. The same object also holds `distinct_session_count` and `artifacts_created_count`.

**"How many web searches were run?"** Read `web_search_count`.

**"How many files moved through connectors?"** `connector_file_download_count` counts the user's completed connector file downloads into any product, and `connector_file_upload_count` counts completed uploads from any product. Both have been counted only from 2026-12-14 and can be null.

**"How many Google Drive, Gmail or Microsoft 365 files were handled?"** The two connector counts cannot answer this. File content that a connector takes or returns inside a tool call is excluded, and that rule leaves those three connectors out. The counts also omit any transfer made on a day when the user had no other activity.